Update Plugin Marketplace, an endpoint of the Claude API's Plugins API for Claude Enterprise organizations, sets a marketplace default that reaches every Plugin in that marketplace lacking a setting of its own. Each such Plugin receives the default as its organization-wide installation setting. The default also covers the future: Plugins added to the marketplace after the call get it too. The request is `POST /v1/organizations/plugin_marketplaces/{marketplace_id}` with the value in `default_installation_preference`.